**Contested prongs in the claude-for-legal worker-classification skill**

The worker-classification skill in Anthropic's claude-for-legal repository directs Claude to call out contested prongs, meaning elements of a classification test whose application is disputed in case law and depends heavily on the facts. Its wording is: "Identify contested prongs explicitly — do not paper over them." The skill notes that having a test stated does not settle how it applies to a given set of facts. Two kinds of prong get flagged: those that require attorney judgment and those that have produced recent litigation in the jurisdiction.